**Q: I came across something called Sosa Governor in the Claude marketplace. What is it, and does "SOSA" mean anything?**

Sosa Governor is a plugin listed in the Claude marketplace, and its purpose is to provide SOSA governance for Claude Code. The name is an acronym: SOSA stands for Supervised, Orchestrated, Secured, Agents. According to its listing, that governance covers classifying MCP tool calls by impact level, placing approval gates on high-impact actions, tracking token budgets and keeping audit logs. The plugin is packaged as one skill, named sosa-governor, together with three hooks: PreToolUse, PostToolUse and SessionStart.